`anthropic.NewUserMessage(blocks...)` is variadic, which lets a manual tool loop in the Anthropic Go SDK place all of its tool results in one user turn. Each argument is a `tool_result` block made by `anthropic.NewToolResultBlock(id, content, isError)`, where `id` is the ID of the `tool_use` block being answered, `content` is the tool's output and `isError` is a boolean.

```go
toolResults = append(toolResults,
    anthropic.NewToolResultBlock(block.ID, result, false))
messages = append(messages, anthropic.NewUserMessage(toolResults...))
```